The Admin API offers a programmatic way to set up customer-owned storage, a bucket in your own cloud account, for Enterprise Frontier Safeguards (EFS, in beta) on Claude Platform. It registers the bucket, activates it, and attaches it. It does not remove the Claude Console from the process, because you still get the setup file there.